**Do I need to clamp workspace overrides to the org limit myself, or will the API reject anything too high?**

It won't reject them. The Set Workspace Rate Limits endpoint of Claude Platform's Rate Limits API stores an override even when it exceeds the organization's limit for the same limiter type. Enforcement then uses whichever of the two numbers is lower, so an oversized override gives the workspace no extra capacity.

Each entry in the response's `limits` carries `org_limit`, the organization's value, which lets you detect the case. An entry with `"type": "output_tokens_per_minute"`, `"value": 1000000` and `"org_limit": 800000` means that 800,000 is enforced. If your tooling should warn about such values, compare `value` with `org_limit` after each update. Changes take effect within about an hour, and setting workspace limits isn't available on Claude Platform on AWS.